A technical writer for a 3D-printer company copied a colleague's terminal command for measuring Claude tokens, saw `"@./CLAUDE.md"` inside it, and wondered whether the command was counting those few characters or the document.

It counts the document. In the `--message` argument of `ant messages count-tokens`, the token counting subcommand of the `ant` CLI, content written as an `@` followed by a file path stands for that file:

```sh
ant messages count-tokens --model claude-opus-5-6 \
  --message '{role: user, content: "@./CLAUDE.md"}' \
  --transform input_tokens -r
```

The Anthropic Python SDK reaches the same result by reading the file in code and passing its text as the content:

```python
messages=[{"role": "user", "content": open("CLAUDE.md").read()}]
```

That list goes to `client.messages.count_tokens`, and the count is in `input_tokens`. Either way, the model ID should be the one planned for inference, because counts are model-specific.